`ApiKey`, `AuthToken` and `ClientOptions.Credentials` are the three ways to give a credential to a Claude API client in the Anthropic C# SDK v13, and only one may be set. Setting a second throws an `ArgumentException`. A `null` value is not counted, so swapping the credential in a `ClientOptions` that you built yourself means setting the old one to `null` first.

```csharp
// v12 sent both; v13 throws an ArgumentException
AnthropicClient client = new() { ApiKey = apiKey, AuthToken = token };
```

```csharp
// Valid in v13
AnthropicClient client = new() { AuthToken = token };
```